**Do I need a special admin client class in the Anthropic Python SDK to work with workspaces?**

There's no need for one. The regular `anthropic.Anthropic()` client handles it once `ANTHROPIC_API_KEY` holds an Admin API key. The Admin API's workspace endpoints sit under `client.organization.workspaces`, with `.create`, `.list` and `.archive`:

```python
import anthropic

client = anthropic.Anthropic()

workspace = client.organization.workspaces.create(name="Production")
print(f"id: {workspace.id}")

for workspace in client.organization.workspaces.list(limit=10, include_archived=False):
    print(f"{workspace.id}: {workspace.name}")
```

A key scoped to a single workspace won't work here, and `.archive(workspace_id)` is irreversible. Other languages spell the namespace differently: Go and C# use `client.Organization.Workspaces`, Java and Rust use `client.organization().workspaces()`, and PHP uses `$client->organization->workspaces`.